At month-end, a finance manager has no time to read every repriced swap and asks one thing: will the leftover balance in the clearing account disappear? In the TRES Finance plugin for Claude Code, the tres-asc845-swap-reprice-skill tells Claude to show aggregate stats during its preview step, alongside the per-transaction table. The stats are:

- total transactions affected
- total outflow fiat
- total inflow fiat before repricing
- total inflow fiat after repricing
- the net clearing account residual, before and after, which should go to $0
- the count of already manually priced subtransactions being overwritten

The residual line answers the manager's question. The final count shows how many hand-set values the run would replace. All of these figures appear before the manager confirms anything.